**A tool call is on hold: two causes and one reply**

When a tool call in a Claude Managed Agents (beta) session stops and waits for you, either the agent's policy is `always_ask`, or the policy is `auto` and it produced no determination. Ruby code sees both as `event.evaluated_permission == :ask`. The decision goes back with the paused event's `id` and one of two strings, `"allow"` or `"deny"`, and the second is the required answer if the run is unattended. The event carrying it is `user.tool_confirmation`.

```ruby
if event.evaluated_permission == :ask
  client.beta.sessions.events.send_(session.id, events: [
    {type: "user.tool_confirmation", tool_use_id: event.id, result: "deny"} # unattended run
  ])
end
```